"I have the event in my hand, but how do I tell what kind it is?" wrote the developer of a knitting-pattern explainer in a team chat. Their Go service receives Claude's reply progressively and needs to branch on what each piece represents.

The plain streaming loop of the Claude API Go SDK answers this with two type switches. `stream.Current()` returns the event, and `event.AsAny().(type)` reveals its concrete type. A content block delta event carries a delta, the incremental piece of content, and that delta needs a second switch on `eventVariant.Delta.AsAny().(type)`.

```go
event := stream.Current()
switch eventVariant := event.AsAny().(type) {
case anthropic.ContentBlockDeltaEvent:
    switch deltaVariant := eventVariant.Delta.AsAny().(type) {
    case anthropic.TextDelta:
        fmt.Print(deltaVariant.Text)
    }
}
```

This code belongs inside `for stream.Next()`, on a stream from `client.Messages.NewStreaming`. The outer switch identifies the event, and the inner one identifies the delta, here an `anthropic.TextDelta` with its `Text`.